# Recipe: an activity record for each Claude Opus 5.6 call in Python

**Use this when** an application on Claude Platform on AWS should keep a line per request that can be looked up later. Anthropic's recommendation is to log activity on at least a 30-day rolling basis, so that usage patterns are visible and issues can be investigated.

**Ingredients.** Install `anthropic[aws]`, the Python package for this platform; `anthropic[bedrock]` is for Amazon Bedrock. The client is `AnthropicAWS`, in beta. Projects arriving from Bedrock drop `AnthropicBedrockMantle` if they used `bedrock-mantle`, or `AnthropicBedrock` or the Bedrock SDK if they used `bedrock-runtime`.

**Method.** Make the call with `with_raw_response.create`, read both request ID headers, and then parse the body.

```python
import logging
from anthropic import AnthropicAWS

logging.basicConfig(level=logging.INFO)
client = AnthropicAWS()

response = client.messages.with_raw_response.create(
    model="claude-opus-5-6",
    max_tokens=1024,
    messages=[{"role": "user", "content": "Hello!"}],
)

logging.info(
    "aws_id=%s anthropic_id=%s",
    response.headers.get("x-amzn-requestid"),
    response.headers.get("request-id"),
)

message = response.parse()
print(message.content)
```

**Pairing it with CloudTrail.** The `aws_id` value is the one AWS CloudTrail indexes, while `anthropic_id` is for Anthropic support. This call is an inference operation, which CloudTrail classes as a Data event, so it shows up there only when data event logging has been configured, at additional CloudTrail cost.

**Note on access.** You configure CloudTrail inside your own AWS account. Enabling logging doesn't open your content to AWS or Anthropic past what is necessary for billing and operating the service.